Kepler separates Claude's reasoning from its own deterministic infrastructure, and Anthropic's April 30, 2026 article says this separation lets a small team build at scale. Claude handles the interpretation layer, which would otherwise require many domain-specific NLP engineers, and Kepler's infrastructure handles the rest. The architecture is modular, so the team improves the reasoning at one stage without touching the rest of the pipeline. As a result, the article states, new capabilities that would take a large team months to ship can be built in weeks.